The Files API is off on a self-hosted Claude Managed Agents server until an operator chooses a place for file contents. For servers on a single host, `directory` is the option designed for that layout. The alternatives are `azure`, `gcs`, and `s3`, each of which needs `store.backend: postgres`. Whichever value fits goes in `files.store.backend`, a setting with no default whose environment variable is `CMA_FILES__STORE__BACKEND`.